**Q: All our skill entries have hashes, yet I still see a burst of downloads whenever someone opens Claude in PowerPoint. Shouldn't the hash prevent that?**

It can't at that moment. When a Claude for M365 pane loads, it holds no copies, so it downloads the `url` of each skill within the 200-skill limit. This is expected for admin-provisioned skills served by a bootstrap endpoint on a third-party deployment.

The hash helps on later loads. When the add-in loads the `skills` array again, including at each scheduled bootstrap call, it downloads the `url` of each skill within the limit, with two exceptions: an entry with inline `content`, and an entry whose `sha256` is the same as when the pane last loaded that skill. In the second case the pane keeps its copy.